A math homework helper on Claude Managed Agents has a side panel meant to scroll the agent's reasoning live. The developer requested previews for thinking, received one opening event, and then waited for text fragments that never came. The closing event held no reasoning either.

This is how event deltas (beta) treat thinking. With `event_deltas[]=agent.thinking` on the stream, only an `event_start` is emitted, signaling that a thinking block has begun. No `event_delta` events, the fragments that carry incremental text for `agent.message`, come after it. The buffered `agent.thinking` event that ends the preview is a progress signal with no thinking content in it.

These events suit a status indicator. The app can show "Thinking…" on the `event_start` whose `event.type` is `agent.thinking` and clear it when the buffered `agent.thinking` arrives. A scrolling reasoning panel cannot be filled from them.